`event.type` is the field to switch on when a Claude API TypeScript stream holds both thinking and an answer. Its `content_block_start` case prints a header chosen by `event.content_block.type`, either `"thinking"` or `"text"`. Its `content_block_delta` case writes content chosen by `event.delta.type`: `event.delta.thinking` for `thinking_delta`, and `event.delta.text` for `text_delta`.

```typescript
for await (const event of stream) {
  switch (event.type) {
    case "content_block_start":
      switch (event.content_block.type) {
        case "thinking":
          console.log("\n[Thinking...]");
          break;
        case "text":
          console.log("\n[Response:]");
          break;
      }
      break;
    case "content_block_delta":
      switch (event.delta.type) {
        case "thinking_delta":
          process.stdout.write(event.delta.thinking);
          break;
        case "text_delta":
          process.stdout.write(event.delta.text);
          break;
      }
      break;
  }
}
```